**`predefined_agents: [{"type": "self"}]` on a Q&A agent (Claude Managed Agents, beta)**

This roster entry lets an agent hand sub-tasks to copies of itself. An agent that answers one question at a time may use it when a question needs many sources or files read. Workflows are then disabled, and the `system` prompt has no sentence about starting a workflow run. Only a question spanning hundreds of documents keeps workflows on. In Python:

```python
agent = client.beta.agents.create(
    name="Docs Q&A",
    model="claude-opus-5-6",
    system="When a question needs many files read, delegate the reading to copies of yourself, then write the answer.",
    multiagent={"type": "multiagent_20261001",
                "subagents": {"type": "enabled", "predefined_agents": [{"type": "self"}]},
                "workflows": {"type": "disabled"}},
)
```